The class `BetaAbstractBrowserToolset20260801` ships in beta in Anthropic's Python and TypeScript SDKs, and you extend it to write a driver, the code that operates a browser for Claude's browser use tool. In the example subclass `MyBrowser`, the constructor accepts a `backend` (your wrapper around a library such as Playwright) and forwards the toolset options to the base class. Each member, meaning one browser action, then calls the backend.

```python
class MyBrowser(BetaAbstractBrowserToolset20260801):
    def __init__(self, backend, **options):
        super().__init__(**options)
        self.backend = backend

    def left_click(
        self, context: BetaToolsetCallContext, input: BetaBrowserLeftClickInput
    ) -> None:
        self.backend.click(input.target, input.tab_id)
```